Before approving a tool for his team, a platform engineer named Wei asks three things. Will it encourage safe habits? Will what the team builds work on different laptops? Will it crowd the model's working context with text nobody needs yet?

The Plugin Developer Toolkit (plugin-dev), which helps build Claude Code plugins, states an emphasis matching each concern in its claude.com marketplace listing. The first is security-first development. The second is portable configurations using environment variables. The third is progressive disclosure patterns, which the listing says balance context efficiency with comprehensive guidance when needed.

That third point matters to Wei because the toolkit carries approximately 21,000 words of documentation. Its guidance is divided among 7 specialized skills, and asking a question such as "what's the best plugin structure?" loads the relevant one automatically.